Vaults carry beta status on every model. They are the Claude Managed Agents feature for registering third-party credentials once and referencing them by ID when a session is created. Their status matches that of the Managed Agents API they belong to, which is listed as beta for all models. An agent running on `claude-opus-5-5` and one running on `claude-haiku-4-5-20251001` therefore both use vaults as a beta feature.